A librarian messages Noor, the developer of a catalog-search MCP server, with a screenshot from the Claude desktop app. The connector shows as connected and signed in, but asking for a search produces "Unexpected error while invoking tool", followed by the search tool's name. Noor starts checking DNS and firewall rules, then hunts for a reference ID to send to Anthropic.

Neither effort fits this error. The message means that Claude's tool call reached her MCP server and that the server returned an error result for it. A failed tool call isn't a connection failure, so there is no `ofid_` reference ID, the identifier that accompanies connection errors. Noor should run the same call in MCP Inspector and check her server's logs. If she ends up reporting it, she supplies the tool name and the time of the failure.